**Why a hidden value can still reach Anthropic**

Suppose a Claude Code session sends a request through a self-hosted Agent Proxy to an Anthropic host, and one header on it is configured for redaction. Anthropic, or the provider serving the site, still receives that header's true value. A third-party provider serves `code.claude.com/docs`, for example. The cause is how redaction works: it removes values from the check that describes a request, while forwarded requests travel to their host with every redacted value intact.